A developer building a Windows training app for hairdressing students notices that instructors sometimes show slides from their desktop and sometimes point a second camera at their hands. She wants her code to tell the two apart so it can lay each one out properly.

The Zoom Video SDK for Windows answers this through the share action, the `IZoomVideoSDKShareAction` object that represents one share stream. The screen share subscription guide in the Zoom plugin's video-sdk skill (anthropics/knowledge-work-plugins) lists what `IZoomVideoSDKShareAction::getShareType()` returns: `ZoomVideoSDKShareType_Normal` for a desktop or window share, and `ZoomVideoSDKShareType_Camera` for a camera share from a second camera.

```cpp
ZoomVideoSDKShareType type = pShareAction->getShareType();
if (type == ZoomVideoSDKShareType_Camera) {
    // second camera share
}
```

Slides from the instructor's desktop arrive as Normal, and the view of the hands arrives as Camera.